During a cleanup, Omar renamed `./commands/status.md` to `./commands/health.md` in his operations team's plugin. The next morning a colleague reports that the status command is gone.

The manifest still names the old file, and Claude Code requires each component path in `plugin.json` to exist. A component whose path is missing doesn't load. The colleague would find the reason in the **Errors** tab of `/plugin`, which shows `<component> path not found: <path>`.

Omar can catch this kind of slip before sharing a change by running `claude plugin validate` in his shell. It checks the paths under every component key, such as `commands`, `agents` and `skills`, and reports the error `Path not found` for one that points at nothing. He updates the manifest entry to `./commands/health.md` and validates again.